Memory in Claude Tag, the notes Claude keeps while working in Slack, is scoped differently from bundles of access. There is no organization-wide memory. Each channel keeps its own notes. Workspace notes saved from public channels are read across the workspace. A private channel reads those workspace notes but writes only to its own store, so what it saves does not become a workspace note.